**Checking whether a stopped response has a token**

A response from the beta Claude Messages API may end because the server paused the turn, because it reached `max_tokens`, or because it reached the server timeout. In each of these three cases a client can find out whether a token exists for continuing the turn. The corresponding `stop_details` types, `pause_turn`, `max_tokens` and `server_timeout`, all carry that answer. No token means the nested object reads `unavailable`; a token means it reads `available` and supplies `token`. The nested object is `stop_details.resumption`.